Responsibility for a call to Claude Models on Google Cloud (Anthropic managed) is split between two companies. Google Cloud handles access: it verifies the caller's Google Cloud credentials and then the IAM permission required for the call. Anthropic receives the forwarded call and validates it. The two access checks and the handoff to Anthropic are all performed, in that order and for each request, by Google Cloud's gateway at `claude.googleapis.com`.